A backend developer returns to an old side project and finds notes referring to a toolkit for building agents on Anthropic's coding assistant. A colleague mentions the same toolkit under a different name, and she wonders whether there are two products.

There is one product with a new name. In the article "Building agents with the Claude Agent SDK," dated September 29, 2025, Anthropic announced that it was renaming the Claude Code SDK to the Claude Agent SDK. The Claude Code SDK was the agent harness that powers Claude Code, Anthropic's agentic coding solution. Anthropic explained that this harness can power many other types of agents too, not only coding agents, and that the new name was chosen "to reflect this broader vision." Her notes about the Claude Code SDK therefore describe what Anthropic renamed the Claude Agent SDK.